**Briefing: What Anthropic's Financial Services Guide Says About Compliance Work**

*Position.* Anthropic's financial services guide to building autonomous AI agents counts compliance among three hidden costs of running financial operations manually, costs that it says compound annually. The other two are employees buried in repetitive tasks and customers departing for better experiences elsewhere. Compliance is listed because it keeps becoming more complex and more expensive.

*The problem as stated.* Regulatory requirements become more intricate each year, the guide says, and manual compliance processes are unable to keep pace. Fines are the direct cost, but the guide identifies a further one in how compliance staff spend their hours. Most of their time goes to repetitive checks, which leaves sophisticated threats getting less of their attention.

*The limit of hiring.* One response to heavier regulation is to assign more people to it. Anthropic's guide calls this unsustainable as regulations continue to evolve.

*The approach described.* A point solution is a tool that patches one problem on its own. The guide reports that leading teams are moving away from fixing each problem that way and are deploying AI agents in its place. These agents, in the guide's description, take on interconnected challenges, and they do so while working within the constraints an institution already has. The guide offers this as its answer to the manual-work problems it lists, of which compliance is one alongside staff workload and customer loss.